# iOS and Android Compared: Platform Pitfalls in the React Native Zoom Meeting SDK

The React Native troubleshooting guide for the Zoom Meeting SDK, shipped in the Zoom plugin (`partner-built/zoom-plugin`) of Anthropic's knowledge-work-plugins GitHub repository, covers five kinds of problem. Three are not tied to a named platform: failed `joinMeeting` calls, failed `startMeeting` calls, and provider/hook misuse. The other two each belong to one mobile platform.

| | iOS | Android |
|---|---|---|
| Problem the guide names | Initialization issues | Language crash risk |
| Identifiers involved | `bundleResPath`, `appGroupId`, `replaykitBundleIdentifier` | `updateMeetingSetting` |
| Advice | Use these optional fields only when needed, and configure them correctly | Avoid passing partial or invalid language values |

**iOS.** The trouble shows up at SDK initialization. All three fields are optional, and the guide attaches two conditions to them: a field should be supplied only if the app needs it, and any field that is supplied has to be configured correctly. A developer facing an iOS init problem should test `bundleResPath`, `appGroupId` and `replaykitBundleIdentifier` against both conditions.

**Android.** The warning concerns a call rather than initialization fields, and the risk named is a crash. The guide flags two kinds of bad language input to `updateMeetingSetting`: values that are partial and values that are invalid. Neither should be passed.

Both entries concern values the developer supplies to the SDK. On iOS the questions are whether an optional field belongs there and whether it is set properly; on Android the question is whether a language value is complete and valid.